"Active (legacy)" is the status label on Claude Fable 5.1, and each word carries part of the meaning. Active says the model is still available; legacy reflects that a different model, Claude Fable 5.2, is now the current Fable model. Claude Fable 5.1 was released on September 1, 2026, and its retirement will come no sooner than September 1, 2027. That date is a lower bound on retirement. Anthropic's advice in the meantime is to consider migrating to Claude Fable 5.2.